Action items, decisions and key discussions can be surfaced by asking questions across an inbox and a set of meeting notes, and meeting summaries and transcripts can be pulled up as well. The plugin that offers these functions to Claude users is Fyxer, as its listing in the Claude marketplace describes.